**Q: Writing a parser for `input_transformations` in the beta Messages API. Which types exist, and should I throw on unknown ones?**

Two entry types exist today: `thinking_dropped`, for a block removed from the prompt, and `thinking_mismatch_allowed`, for a block that failed a check but was still shown to the model. Both carry the same three fields: `type`, `path` (the block's location in your request) and `reason` (which binding check it failed).

```json
{"type": "thinking_dropped", "path": "messages.1.content.0", "reason": "model_binding_mismatch"}
```

Don't throw on anything else. More entry types may be added over time, so your client should ignore types it does not recognize. The array is part of `POST /v1/messages` responses and requires the header `anthropic-beta: thinking-binding-controls-2026-08-01`.